Sessions that take minutes to start or resume in a Claude Code self-hosted environment may be waiting on git. In a fleet where every runner starts with an empty disk and no `checkout` hook is set, the repositories are cloned afresh before Claude Code starts, and a resumed session on an empty disk repeats the wait. A fresh clone is one possible cause. To measure start times, track `claude_code_self_hosted_runner_session_init_duration_seconds`. Self-hosted environments are in public beta for Team and Enterprise plans.